The volunteer who maintains a hobby club's Windows meeting app saves captions to a file as minutes, but the file fills with half-finished versions of the same sentence. She wants to keep only the settled lines.

The Video SDK Windows example on live transcription in the partner-built Zoom plugin (Anthropic's knowledge-work-plugins repository) notes that interim results may be revised, and it marks final captions by message type, where `info` is the incoming caption:

```cpp
msg.isFinal = (info->getMessageType() ==
               ZoomVideoSDKLiveTranscriptionOperationType_Complete);
```

Each caption is copied into a `TranscriptionMessage` struct with the fields `speakerName`, `text`, `isFinal` and `timestamp`, then passed to a `std::function` handler that the app supplies through `SetMessageHandler`. The volunteer's handler can test the flag, as the example's does, with `SaveTranscript` standing for the app's own saving function:

```cpp
if (msg.isFinal) {
    SaveTranscript(msg.speakerName, msg.text);
}
```